A ride-sharing company's support service has long passed trace context between its services in the B3 format. Its developer turned on tracing in the Anthropic SDK, yet the Claude API's spans still show up as separate traces outside the support request.

The cause is the propagator, the OpenTelemetry component that writes trace context into request headers. The Claude API reads each request's trace context from the W3C `traceparent` header, and the Anthropic SDK writes that header with the application's propagator. An application that uses a propagator other than W3C trace context, such as B3, has to also add the W3C trace context propagator, alongside the one it has.

The application's sampler has an effect too. The sampled flag in `traceparent` follows it, and when that flag is off, the Claude API doesn't emit the request's span or the spans under it.